Non-text content in session transcripts from Anthropic's Compliance API is never returned as raw file bytes. Local sessions, which run on users' machines, replace each image, PDF, or other binary or structured block with a placeholder `text` block, for example `[image content not shown]`, with `truncated` set to `true`. Remote sessions, which run in the cloud, handle the same content differently and omit non-text blocks.